The owner of a small IT services company sees a large total attached to the open deals in his customer tracking system and is tempted to count it as this quarter's income.

The growth-pulse skill, part of Anthropic's Small Business plugin, warns Claude not to report CRM forecast value as revenue. A CRM is the system that tracks contacts and deals, such as HubSpot, from which the skill pulls deals by stage. The skill states the principle this way: "Deal values are hopes; invoices are facts." Claude is told to label which is which. In the owner's growth report, the value of his open deals appears marked as forecast, while invoiced amounts are marked as such, so neither figure is passed off as the other.